**In Rust, I list user profiles, sort by `updated_at`, and look at the newest ones to spot Enterprise Frontier Safeguards changes. It misses things. What's wrong with the approach?**

Both halves of it. First, a listing on Claude Platform never includes the Enterprise Frontier Safeguards (EFS) status: `programs.efs` comes back as `null`, which Rust and Python show as `None`, Ruby as `nil`, and Java as `Optional.empty()`. Second, an EFS status change doesn't always update the profile's `updated_at` (`updatedAt` in Java and PHP, `UpdatedAt` in C# and Go), so sorting on it doesn't show which customers to check again.

The status appears when you retrieve an individual profile:

```
GET /v1/user_profiles/{id}
```

Read `programs.efs` from that response.